Each parcel in a courier company's app needs a five-word delivery note, and the developer sees no reason for Claude Sonnet 5.6 to reason first. Sending `thinking: { type: "disabled" }` to the Claude API returns a 400. Lowering the effort and retrying returns the same error, and a small thinking budget, meaning a fixed token allowance for reasoning, is refused with a 400 as well.

Thinking is always on for Claude Opus 5.6, Claude Sonnet 5.6 and Claude Opus 5.5, and no effort level makes disabling it valid. The available control is depth, set through `output_config.effort`. It defaults to `medium` on these three models and goes down to `low`. In TypeScript, the developer drops `thinking` and sets the effort:

```typescript
const response = await client.messages.create({
  model: MODEL_ID, // Claude Sonnet 5.6, Opus 5.6 or Opus 5.5
  max_tokens: 16000,
  output_config: { effort: "low" },
  messages: [{ role: "user", content: "Shorten: leave the box behind the blue gate." }],
});
```